`File.Create(Path.Combine(outDir.FullName, file.ID))` opens the local target for each Claude Managed Agents session file (beta) that C# code saves. It names the file by ID because `file.Filename` was picked by the agent or the uploader. The line sits in a loop over `files.Paginate()`, where `files` is the result of `client.Beta.Files.List` for the session, and entries that aren't downloadable are skipped first.

```csharp
var outDir = Directory.CreateDirectory(Path.Combine("session_files", session.ID));
await foreach (var file in files.Paginate())
{
    if (file.Downloadable != true) continue;
    using var download = await client.Files.Download(file.ID);
    await using var target = File.Create(Path.Combine(outDir.FullName, file.ID));
    await (await download.ReadAsStream()).CopyToAsync(target);
}
```